An architecture firm's plan-review assistant points Claude at floor-plan images by web address. Every request generates a freshly signed link, so the address in turn one never looks the same twice. The developer's workaround was to issue very long-lived links purely to keep the history stable.

Short-lived links are fine. Preserved thinking on the Claude API subjects replayed `thinking` blocks to a prefix check, verifying that the conversation before them is unchanged. For an image or document, a rotated or re-signed URL passes, provided it serves the same bytes.

That condition deserves attention. If an architect overwrites the file with a revised plan, or the storage layer recompresses the image, the new link no longer serves the same bytes and the allowance does not apply. Keeping each uploaded version immutable, and appending revisions in new messages, leaves earlier content intact.